Long-running MCP tools can hit a time limit on a self-hosted Claude Managed Agents server: with default settings, the server gives up any MCP tool call that is still running after 4 minutes. A report-building tool that needs eight minutes would be dropped halfway through. To let such a call finish, increase `limits.mcp_call_timeout` above its `4m` default, for example to `10m`. Its environment variable is named `CMA_LIMITS__MCP_CALL_TIMEOUT`.